Five branch libraries share a catalog assistant whose settings are identical except for the name. The developer maintains five near-duplicate files and also worries that a deeply nested setting has no matching command-line flag.

One file is enough with the `ant` CLI, the Claude API's command-line tool. It reads a full request body as JSON or YAML on stdin and sends every field in it, nested fields with no matching flag included. It then merges those fields with any flags, and a flag wins where both set the same field.

```bash
ant beta:agents create --name "Eastside Branch Assistant" < agent.yaml
```

Even if `agent.yaml` has its own `name`, this beta agent is named by the flag. The CLI also reads and sends any file that the document names through an `@` reference, so the document must come from a trusted origin.